`Could not load the default credentials` and `Could not load credentials from any providers` are Claude Code errors about cloud provider credentials. `ChainedTokenCredential authentication failed` and `CredentialUnavailableError` belong to the same group. For all four messages, the place to look is the credentials for Amazon Bedrock, Google Cloud's Agent Platform or Microsoft Foundry.